**Q: What am I signing up for if my MCP server grants no-expiry webhooks? And how do I ever get rid of dead endpoints?**

Under SEP-3415, the MCP Events Extension proposal created 2026-10-05, returning `refreshBefore: null` from `events/subscribe` makes keeping the subscription alive your job. The client is not expected to refresh or unsubscribe, ever. Your server therefore MUST persist no-expiry subscriptions across restarts, because a client that never refreshes would never detect or repair one that was silently dropped.

Expiry also stops collecting orphans and dead endpoints for you. In its place, the server MAY drop a no-expiry subscription after sustained delivery failure over a window that the server defines, and it SHOULD attempt to send a `terminated` envelope when it does so.